**zoom/scribe-quickstart and the proxy architecture**

The zoom/scribe-quickstart repository is Zoom's official quickstart for Zoom Scribe. According to the Samples Validation reference in the Scribe skill of the Zoom plugin for Claude, this quickstart confirms that a Node/Express proxy architecture is a valid implementation model. In that arrangement, the developer's own server, built on Node and Express, acts as a proxy for Scribe requests.